**How streamed tool input arrives in the Claude Messages API**

A tool call from Claude appears in the response as a `tool_use` content block, and its `input` holds the arguments for the tool. In a streaming request, that input is not delivered whole. The block opens with a `content_block_start` event containing `input: {}`. A client that reads this value as the arguments finds nothing, because the empty object is a placeholder. The real arguments follow in a sequence of `input_json_delta` events, each holding a piece of text in its `partial_json` field.

The two values have different types: one is an object and the others are strings. This is deliberate. The empty object reserves the block's position in the content array, while the string deltas supply the material for the actual value.

Assembling the input takes three steps, known as the accumulation contract:

1. When `content_block_start` arrives with `type: "tool_use"`, set `input_json = ""`.
2. Each time a `content_block_delta` arrives with `type: "input_json_delta"`, run `input_json += event.delta.partial_json`.
3. When `content_block_stop` arrives, parse the string.

These steps stay the same whether or not the tool definition sets `eager_input_streaming`, the field that turns on fine-grained tool streaming for a user-defined tool. The difference lies in what a client may assume at step 3. Under fine-grained streaming the server forwards fragments without validating them, so the joined string might not be valid JSON.